**How does the Ruby SDK express a field with two possible types?**

*I've hand-written JSON Schema for years and would normally reach for `anyOf`. Now I'm defining Claude structured outputs as Ruby classes. Is there an equivalent, and which keyword does it produce?*

There is: `Anthropic::UnionOf[T1, T2]`. In the Anthropic Ruby SDK it declares a union type, meaning a field that may hold either of the listed types, and the SDK maps it to JSON Schema `anyOf`. Use it as the field's type within an `Anthropic::BaseModel` subclass:

```ruby
class Answer < Anthropic::BaseModel
  required :value, Anthropic::UnionOf[Float, String]
end
```

The `value` field becomes an `anyOf` over those two types. Don't confuse it with `Anthropic::EnumOf[:a, :b]`, which lists permitted values, whereas `UnionOf` lists permitted types.